Wanting to be thorough, Tomas marks every broken inventory lookup in his warehouse bot twice, once with an error flag and once with a failure label. The Claude API's beta Messages endpoint does not allow that: on a `tool_result` block, which returns a tool's output, `status` and `is_error` cannot be sent together. He needs only one, because `status: "failed"` means the same as `is_error: true`. The values `completed` and `failed` both end the tool call. Leaving `status` out is also valid. In that case the call ends as `failed` if `is_error` is true, and as `completed` otherwise, so his successful lookups need neither field. Either block below reports the failure.

```json
{"type": "tool_result", "tool_use_id": "call_stock_9", "status": "failed", "content": "Scanner offline"}
```

```json
{"type": "tool_result", "tool_use_id": "call_stock_9", "is_error": true, "content": "Scanner offline"}
```